A student building a form-filling project wonders how an agent can click the right button if it never checks where the pointer is. He is reading the README for `browser-use-demo`, the Browser Automation Demo in Anthropic's claude-quickstarts repository.

According to that README, tracking the pointer matters less in a browser. The computer use action `cursor_position`, which gets the cursor's (x, y) pixel coordinate, is called less relevant because the `ref` parameter provides reliable element-based targeting and replaces the need for cursor tracking. A `ref` is an identifier that the demo's JavaScript utilities generate for a page element. The README says refs work across screen sizes and layouts, unlike pixel coordinates that break when windows resize.

For his form, `read_page` returns the refs, `form_input` takes a `ref` and a value, and `left_click` accepts either `ref` or `coordinate`.